A developer at a podcast network saves her place in the organization's Claude event history between runs. To tidy the database, she trims the saved marker's prefix and rebuilds it later, and she has also considered sending both a start marker and an end marker to fetch a slice.

Neither idea fits the Compliance API. Its pagination cursors (`first_id`, `last_id`) and page tokens (`next_page`) are opaque strings. They have to be stored whole and sent back exactly as received, because their internal format is not stable and code that parses them will break without notice.

The slice is ruled out as well: a request may set `after_id` or `before_id`, but only one of the two. To bound a period on the Activity Feed, she can use time filters such as `created_at.gte` and `created_at.lt`.